Defining tools, resources and prompts with MCP is taught in Claude Academy's "Claude with Google Cloud's Vertex AI" course, together with the client side: MCP clients, how to implement one, how to access resources and how prompts are used in the client. A lesson on the server inspector is included too. MCP stands for the name of the module that gathers these lessons, "Model Context Protocol".